An assistant such as Claude may need to reach an outside service, pull in data from several sources, and carry out actions for the person using it, all while staying secure and under that person's control. One open standard from Anthropic provides a standardized way to meet each of these needs. It is the Model Context Protocol, or MCP, which also underlies Claude's connectors.